**Stopping privilege escalation in an agent's container**

Each privilege risk in a Docker container that runs a Claude Code or Agent SDK agent has a matching option. To avoid running as root, pass `--user 1000:1000`. To close off setuid binaries as a way of gaining privileges, add `--security-opt no-new-privileges`. To block more syscalls than the roughly 44 that Docker blocks by default, supply a custom profile with `--security-opt seccomp=...`. To strip capabilities like `SYS_ADMIN` and `NET_ADMIN`, which could allow escalation, use `--cap-drop ALL`.

```bash
docker run --user 1000:1000 \
  --security-opt no-new-privileges \
  --security-opt seccomp=/path/to/seccomp-profile.json \
  --cap-drop ALL agent-image
```